The Chronograph MCP server is the connector through which Claude users reach their Chronograph data. Its Claude marketplace listing names five things that users can do with it: query portfolio data, analyze investments, search for entities, retrieve performance metrics, and access Chronograph's help documentation. Four of these concern investment data, and the last concerns Chronograph's own documentation.